Why would a 5 MB screenshot show up as a download chip in a hillclimb `report.html` while a 300 KB one is embedded? The report build for the claude-api skill's eval reports (state schema v2) converts path-referenced files into `data:` URIs only when they are smaller than 2 MB, and bigger ones get the chip. The rule applies to paths given in the `ref` field of an `Attachment`, the object that describes an artifact.